A developer named Pedro has volunteered to add an endpoint to the pyvar codebase, hosted at github.com/fibtecltd/pyvar. Before writing anything, he wants to learn how existing routes are organized and how incoming requests are modeled, so that his change follows the project's habits.

The Pyvar Arch API Gateway plugin, listed in the Claude plugin marketplace, is aimed at people in his position. It includes one skill, named pyvar-arch-api-gateway, which its listing describes as architecture notes for contributors to the pyvar codebase. The notes explain how the pyvar API gateway is built. Among the topics the listing names are the gateway's FastAPI routers and route conventions and its Pydantic v2 request models, which are the two things Pedro set out to understand. He can get the skill by adding the plugin from its marketplace page with the "Add to Claude" button.